A small publisher translates long fantasy series and has been chopping each manuscript into chunks, which lets character names drift between chapters. Its infrastructure lives on Microsoft's cloud, and the lead developer wants a Claude model there that can hold far more text at once.

Claude Fable 5.1 (`claude-fable-5-1`) launched on September 1, 2026 with a 1M token context window by default, 128k max output tokens, and always-on adaptive thinking. Claude Mythos 5.1, released the same day for Project Glasswing participants, had identical specifications.

The publisher can reach Claude Fable 5.1 through Claude in Microsoft Foundry. The launch also covered the Claude API, Claude Platform on AWS, Claude in Amazon Bedrock, and Claude Models on Google Cloud (Google managed). A translation longer than 128k tokens still has to be produced across several responses.